**Q: I'm new to this. What does Anthropic say makes Claude Opus suited to defensive security work, and is it offered through other companies too?**

Anthropic presents Claude Opus as a model for cyber defense and gives three reasons on its cybersecurity solutions page. In its words, "Opus reads code carefully, understands real risks, and sustains the long workflows that continuous defense requires." The description refers to Claude Opus without giving a version number. As for availability, Anthropic says that cyber defense powered by Claude Opus is available through its partners, so other companies are one route to it.